# Worked example: checking a large plugin against Plugins API upload limits

A team in a Claude Enterprise organization plans to upload a plugin called `data-tools` with `POST /v1/organizations/plugins`, part of the Enterprise-only Plugins API. They measure the package first.

| Item | Measured | Limit | Result |
| --- | --- | --- | --- |
| Request body | 90 MB | 200 MB | Passes |
| Uncompressed total | 230 MB | 200 MB | Fails |
| Files | 4,100 | 5,000 | Passes |
| Deepest path | 13 levels | 12 levels | Fails |
| Longest path | 310 characters | 472 characters | Passes |
| Longest file name | 80 characters | 255 characters | Passes |

The deepest file sits eleven folders down, inside a top-level folder that wraps the archive. Depth counts both the file name and that wrapper, which gives 13, so dropping the wrapper brings it to 12. Path length counts the wrapper too. The team also deletes 40 MB of sample data to reach 190 MB uncompressed. Had the body itself exceeded 200 MB, the answer would have been `413` with error type `request_too_large` instead of `400`.

The target marketplace has its own ceiling of 1,000 plugins, and plugins that the API doesn't list count toward it. Anthropic can raise that ceiling and the file count limit.

The first upload returns `400`. Such refusals carry no `error_code` and store no plugin or version unless the rule says otherwise, so the team reads `message`: two skills share a name. Because `message` may leave problems out, they review every `SKILL.md` for valid YAML frontmatter with `name` and `description`, and strip an `<example>` tag from one description, since XML tags are barred there. Two commands cannot share a name either, nor can two agents, though their `commands/db/export.md` and `commands/csv/export.md` differ because a subfolder joins the name unless the manifest names the file or subfolder directly. Additional server checks could still refuse the retry.